**Events that agent hooks support**

Agent hooks (`type: "agent"`) in Claude Code are experimental hooks that spawn a subagent with tools to verify a condition. They can be attached to the same lifecycle events as prompt-based hooks (`type: "prompt"`), which make a single LLM call. One event is left out: `PermissionRequest` is not supported for agent hooks. Every other event on the prompt hook list carries over.